**Reminding Claude Code of uncommitted changes after every compaction**

Compacting a long conversation discards detail, so it helps to show Claude the current list of uncommitted changes each time it happens. Git can produce that list with `git status --short`, and Claude Code can add the printed text to context automatically. The piece that connects them is a hook of type `command` on the `SessionStart` event, limited by the `compact` matcher:

```json
{
  "hooks": {
    "SessionStart": [
      {
        "matcher": "compact",
        "hooks": [{ "type": "command", "command": "git status --short" }]
      }
    ]
  }
}
```